The `k12-lesson-differentiation` skill in anthropics/k12-teacher-skills limits handwriting lines on printable pages to full-sentence answers. Claude adds them by default in K–5, and from grade 6 up when the teacher asks for them. Students do their math work in open space, but a math task whose answer is a written response follows the regular rules for handwriting lines. Whenever lines are drawn, they must all be the same distance apart.